An engineering manager at a game studio in Osaka was filling in his team's calendar for the middle of 2026. He had heard that Anthropic would bring a developer event to Japan, and he wanted the exact day and city so that he could avoid booking a release on top of it.

The event was Code with Claude Tokyo, which Anthropic scheduled for 10 June 2026 in Tokyo. It belongs to Code with Claude, a series of developer events that Anthropic hosts. The Tokyo event page described a day of hands-on workshops, live demos of new capabilities, and conversations with the teams behind Claude. Anthropic also announced that the 10 June Tokyo event would be livestreamed, with registration needed for access, so the date mattered for teammates who would watch remotely too.